The on-call engineer for a release-notes writer needs a runbook entry for a `403` whose code on `/v1/messages` is `linked_billing_required`. It belongs to Claude Platform OAuth linked billing (beta) and reaches organizations that Anthropic has limited to billing customers, meaning that they can't pay for requests themselves.

The entry should list three checks, in this order:

1. Does the request bill a customer? It needs `bill_to: "user_profile"` in `billing_policy`, or a customer's access token. Requests that send `billing_policy` also need the beta header `user-profiles-billing-2026-10-01`.
2. Whose organization is the user profile linked to? The profile is the record of yours that a customer's Claude organization connects to. A link to the organization that owns the app works only while the app's status is **Testing**.
3. Is the profile's `access_type` set to `passthrough`? Any other value causes the refusal.